Not everything needs rework when traffic leaves `claude-opus-5`. Code sized for a 1M token context window and 128k max output tokens still fits, prompt caching still has a 512-token minimum, and mid-conversation system messages remain available. Prefill and sampling parameters are restricted just as before. All of this carries over from Claude Opus 5, along with the Messages API and tool use patterns, when the destination model is Claude Fable 5.2.